**Capping the length of each answer**

Marek writes software for a recipe site and sends Claude thousands of recipes in bulk to get short blurbs. He wants an upper bound on output, and he is puzzled that with a limit of 500 many blurbs come back far shorter.

In the Message Batches API (beta endpoint `POST /v1/messages/batches`), each request's `params` object includes `max_tokens`, the maximum number of tokens to generate before stopping:

```json
{"max_tokens": 500}
```

It is a ceiling and not a target: Claude models may stop before reaching it, which explains the short blurbs. Different models also have different maximum values for `max_tokens`. If Marek later raises the number for long-form articles or switches the `model` in his requests, he should check the maximum allowed for that model.